**Slash commands for Hugging Face Skills: which one does what?**

The marketplace listing for Hugging Face Skills, a plugin used from Claude Code, names three commands:

```
/hugging-face-model-trainer
/hugging-face-datasets
/hugging-face-evaluation
```

The first, `/hugging-face-model-trainer`, fine-tunes LLMs (large language models) on cloud GPUs. Dataset management belongs to `/hugging-face-datasets`. For running benchmarks, the command is `/hugging-face-evaluation`. These three correspond to the model training, dataset, and model evaluation skills among the plugin's 8 specialized skills. Commands are one way in, and the listing also says skills can be invoked with natural language prompts, for example "Run evaluations on my model and update the model card".